A draft Terraform-era habit shows in the plan of an e-sports league's developer: one secret and one certificate per machine, for three machines that will carry Claude's requests to the match-statistics server. None of that extra issuing is needed.

With MCP tunnels (research preview on Claude Platform) on Docker Compose, the same tunnel token and certificates work across all replicas. Adding a VM takes three actions: copy the `mcp-tunnel/` directory to it, set `TUNNEL_TOKEN`, and start the containers. For a tunnel installed with programmatic access, each host runs this inside the copied directory:

```bash
export TUNNEL_TOKEN=$(sudo cat data/tunnel-token)
docker compose up -d
```

In the manual flow, `TUNNEL_TOKEN` is instead the value copied from the Claude Console. Because the compose file has no default for the variable, every host needs the export again after a reboot or in a fresh shell.